**A teammate enables `edit` and forgets the policy**

Months after launch, someone adds `{"name": "edit", "enabled": True}` to a Claude Managed Agents (beta) agent and sets no permission policy. With the Python toolset below, `edit` calls wait for approval, while `web_fetch` keeps the settings written in its own entry and all other built-in tools remain off.

```python
{
    "type": "agent_toolset_20260401",
    "default_config": {
        "enabled": False,
        "permission_policy": {"type": "always_ask"},
    },
    "configs": [
        {
            "name": "web_fetch",
            "enabled": True,
            "allowed_domains": ["help.example.com"],
            "permission_policy": {"type": "auto"},
        },
        {"name": "edit", "enabled": True},
    ],
}
```

Each per-tool entry belongs in `configs`, and the fallback that caught `edit` is the `always_ask` policy in `default_config`.